Priya, an operations analyst at a logistics firm, wants a small script to pull her team's tickets from the company tracker. She needs to know where to send requests and how to prove who she is.

The Jira Cloud REST API endpoint reference in the `jira-api` skill, part of the Jira plugin in Anthropic's GitHub repository anthropics/claude-tag-plugins, sets this out. Every request goes to `${JIRA_BASE}`, the site URL, such as `https://your-domain.atlassian.net`. Authentication is HTTP Basic: the header `Authorization: Basic <base64(email:api_token)>`, which `curl -u` builds for her. She also sends `Accept: application/json`, and adds `Content-Type: application/json` on any request that carries a body.

```
curl -u "email:api_token" \
  -H "Accept: application/json" \
  "${JIRA_BASE}/rest/api/3/myself"
```

This GET has no body, so it needs no `Content-Type` header. A request that creates or updates an issue does need one.